Dmitri, an identity administrator, configured automatic account creation for Claude months ago, but his monitoring script now reports `login_only`. The Claude Compliance API call `GET /v1/compliance/organizations/{organization_id}/settings` reports the enforced mode, which can differ from the saved one.

The entry `sso_provisioning_mode` has type `provisioning_mode` and says how members are provisioned. Its value is `jit_advanced`, `jit_permissive`, `login_only`, `scim_advanced` or `scim_permissive`. A configured mode shows up only while the mechanism behind it is active. The just-in-time modes (`jit_advanced`, `jit_permissive`) need single sign-on enabled, and the SCIM modes (`scim_advanced`, `scim_permissive`) need directory sync enabled. In any other case the response says `login_only`, whatever configuration is stored. Dmitri's next step is to check whether single sign-on or directory sync, whichever his mode depends on, has been switched off.